Order management, risk calculation and settlement processing emerged as the natural service boundaries in a monolithic trading system after an analysis covering millions of lines of code. Claude Code performed that analysis for a financial services firm that was breaking the system into microservices. The firm is not identified, and the account is a sample scenario illustrating architecture transformation in Anthropic's Code Modernization Playbook.